During sprint planning for a code-review bot built on Claude, one engineer proposes a quick upgrade. The team's Azure key for Claude is RSA, he has heard that AES is preferred, and he suggests creating a new AES version under the same key name so that nothing else has to change.

The team should reject that ticket. With customer-managed encryption keys (CMEK) on Azure Key Vault, Anthropic's strong recommendation of 256-bit AES is about new keys. For an RSA key that is already in use for CMEK, the rule is different: don't add an AES version to it, because moving an existing key to AES isn't currently supported.

The slip is easy to make, since running `az keyvault key create` with a name that the vault already uses adds a new version to the existing key. RSA keys of 3072 bits or larger remain supported, so the bot can keep its RSA key.